A market access consultant is tired of competitor summaries that call a drug effective and well tolerated without a single figure. For Level 1–2 competitors, meaning marketed and late-stage drugs, the Research phase of the asset-comps skill in Anthropic's anthropics/life-sciences repository demands numbers.

Efficacy must come with specific figures (response rates, confidence intervals, p-values), along with the population, line of therapy and comparator, for each pivotal trial. Safety must be given as incidence rates, not just "common AEs" (adverse events). Claude is also told to gather dosing and route, which covers dose, frequency and route of administration, and each drug's limitations and unmet needs. Two further items are conditional: commercial context from public filings applies if the drug is marketed, and head-to-head data is collected if available.